**The two components of Slint AI Plugins, compared**

Slint AI Plugins, a plugin in the Claude marketplace, is delivered as two parts, and its listing describes them in different ways.

Slint Docs is described by where it connects. Its entry gives a single destination, docs.slint.dev.

The component named `slint` is described by when to use it and what it covers. The occasions for use fall into two groups:

1. Work on `.slint` UI (user interface) code itself: writing it, editing it, debugging it, or reviewing it.
2. Work on connecting that code to another language: wiring it to Rust, C++, JS or Python.

Its entry then lists five subjects:

- the Slint language
- layout
- compile-time gotchas, meaning pitfalls that show up when code is compiled
- interop, meaning code in different languages working together
- an MCP server

| | Slint Docs | `slint` |
|---|---|---|
| Described by | The address it connects to | Its use cases and topics |
| Key detail | docs.slint.dev | `.slint` UI code |
| Other languages named | None | Rust, C++, JS, Python |

The names are easy to confuse, since both contain the word Slint. Slint Docs is the one tied to docs.slint.dev, and lowercase `slint` is the one whose entry lists coding tasks and topics. Both come with the same plugin.